Searching bills and vendors and managing payables are tasks a user can hand to Claude once Claude is connected to their Light account. Light is a finance platform for company spend, bills, cards and accounting, and the connection is made through the Light connector in the Claude marketplace. Among the tools that connector lists are `get_bill_details` and `search_bills`.